**Q: Can my MCP server push progress notifications on its own, with a token it makes up, or for a job whose request already finished?**

It can't. Under Model Context Protocol (MCP) version 2026-07-28, a `notifications/progress` message MUST only reference a progress token that meets two conditions: the token was provided in an active request, and it is associated with an operation that is still in progress.

A token invented by the server fails the first condition, since tokens come from the client in the request's `_meta.progressToken`. A token from a finished job fails too, because its operation is no longer in progress, and progress notifications must stop after completion. Tracking which tokens are active, as the specification recommends for clients and servers, helps a server stay within this rule.